**Q: I run Claude Code with `-p` from a script and get "this workspace has not been trusted." I never see a prompt to accept. How do I trust the folder?**

Non-interactive mode (`-p`) doesn't show the trust dialog, which is why you haven't seen one. There are two ways to clear the warning.

One is to run `claude` interactively in that directory once and accept the trust dialog.

The other, for `-p` runs, is to set the `hasTrustDialogAccepted` entry yourself in `~/.claude.json`:

```text
projects["/Users/you/project"].hasTrustDialogAccepted: true
```

Here `/Users/you/project` is an example. Use the exact `projects` key that the warning prints for your workspace. Until the workspace is trusted, Claude Code doesn't apply the project's `permissions.allow` rules or `permissions.additionalDirectories` entries.